An organization that already manages devices with Jamf, Intune, Workspace ONE, or Group Policy can use that MDM (mobile device management) system to deliver the configuration that points the Claude Desktop app at its inference provider. A bootstrap server and the Enterprise Admin Console are the other two routes. When the provider is the Claude API, choose between MDM and a bootstrap server. These are the configuration delivery models for Claude Desktop on third-party (3P).